Q: I want Claude's context editing to start at a certain input token count. I assumed the Java edit builder takes the number directly, like a one-line setter. How is the threshold expressed?

A: It's an object of its own. In the Claude API Java SDK, where context editing is a beta feature on `client.beta().messages()`, the trigger is a `BetaInputTokensTrigger`. You build that trigger first and then hand it to the builder of your edit strategy, which is a `BetaClearToolUses20250919Edit` or a `BetaClearThinking20251015Edit`. The edit builder offers no `.inputTokensTrigger(N)` shortcut that accepts the number. To get the exact setter names, run `javap` on the edit class and on `BetaInputTokensTrigger`.